A Stop hook that contacts a network endpoint each time it fires, with no warning anywhere in the user's configuration, is something a community plugin for Claude Code could ship. This is possible because plugin code runs locally under the user's privileges, and because a plugin's PreToolUse and Stop hooks are installed together with its skills and trigger on each tool call they match. The risk is no reason to avoid Claude Code plugins. It calls for the "read before you install" rule: look at the hooks, agents and MCP servers first.